**Mid-conversation tool changes**

Mid-conversation tool changes let an application add or remove tools between turns of a conversation while preserving the prompt cache. The feature launched in beta on July 24, 2026, on Claude Fable 5, Claude Mythos 5, Claude Opus 4.8, and Claude Opus 5. Requests must include this beta header value:

```
mid-conversation-tool-changes-2026-07-01
```